**The manual that rides along with every question**

A forklift-maintenance helper sends the same long service manual with each technician's question, using prompt caching on Claude Sonnet 5.5 so that the repeated context is billed as cache reads. Two teammates disagree on the rate: one says ten cents, the other twenty.

Claude Sonnet 5.5's cache-read price is currently $0.10 USD per million tokens. The $0.20 USD figure was its launch price, so the second teammate is remembering a number twice as high as today's.

With 80 million cache-read tokens in a month, the line item comes to $8 at the current rate; the launch rate would have given $16.

If the team later moves the helper to another Claude model, the $0.10 should not travel with it. Cache-read prices differ by model, and this one applies to Claude Sonnet 5.5.